If you want to run `helm upgrade` later on the sandboxes of self-hosted Claude Managed Agents, their values file needs a `release` line such as `release: 1.2.3`. Both Helm charts in the release archive reject upgrades when that line is missing, so reuse the one in `cma-server-values.yaml`. A GKE install also specifies `platform: gke`, the registry under `image.registry`, and network rules under `egress`. All of this is saved as `cma-values.yaml` and passed to the sandboxes chart, `cma-sandboxes`, with `helm install cma kubernetes/chart --namespace cma -f cma-values.yaml --wait`.